**Curious about internals: when Claude discovers a deferred tool mid-conversation, where does its definition end up?**

It arrives inline in the conversation. With the Claude API's tool search tool (Claude 4.5 and later models), tools marked `defer_loading: true` are left out of the system-prompt prefix.

Once a search turns up one of those tools, the API appends a `tool_reference` block to the conversation. This is a small pointer that names the tool:

```json
{"type": "tool_reference", "tool_name": "get_weather"}
```

Before the content is passed to Claude, the API swaps the pointer for the tool's full definition. It can do so because your request still contains every definition, deferred or not, in the `tools` array.